**A sync job holding an outdated agent version**

A nightly job tries to update an agent using a `version` value that has since gone stale. The request no longer agrees with the agent's current state, so the beta Claude Managed Agents API rejects it. To catch this case dependably, the job compares the HTTP status code with 409 and never inspects the wording of `message`, which may be different in the future. The error type that accompanies this status is `conflict_error`.